`output_config={"effort": "low"}` changes three things about how Claude Sonnet 5.6 works on a Messages API request. The model spends less on thinking overall. On simpler requests it may do no thinking at all. It also verifies its own work less. Effort is the parameter that controls how much this model thinks, and `low` is the level recommended as the starting point for code that ran without thinking on an earlier model.